**Do status changes on a Linked billing app ever rewrite the spend caps that customers have already saved?**

No, in either direction. A spend cap limits what your app can bill a customer each month, and with Linked billing (Claude Platform OAuth, in beta) the saved setting survives both transitions. When a live app's change is in review or not approved, an organization that's already linked keeps its setting, whether that's a cap above $50 USD or no cap at all. If the customer changes the cap during that period, the testing rules apply to the change. Going the other way, a cap that a customer saved while the app was in testing stays in place after the app goes live. From then on, the customer can raise it or remove it.